**Email to finance: what the Claude subscription's API credits mean for our budget**

Subject: Claude API credits, answers to your four questions

Hi Dana,

*Do we need a card on file for the API?* No. Claude Max, Ultra, and Team plans include monthly Claude API credits, and we can build and run our own applications and agents on them without adding a payment method to Claude Platform. They start arriving once a Claude Console organization is linked to the plan.

*How much is it?* Max brings $100 USD a month, Ultra brings $200 USD, and Team brings one pooled amount of up to $500 USD. Our contractors on Pro get none, since Free, Pro, and Enterprise plans aren't eligible.

*Will the new hire's seat raise this month's amount?* It will raise next month's. A Team credit is based on the seats on the plan at the start of the billing month, and that rule applies to the first credit too. We have three Standard and two Premium seats, which gives $260 USD. The added Premium seat makes the following credit $360 USD.

*Could a top-up happen while credits remain?* Yes, if we purchase credits and turn on auto-reload. Auto-reload considers only the purchased balance and fires when that balance reaches our threshold, regardless of leftover included credits.

The claim itself happens on claude.ai in a web browser, which is also true for eligible plans bought through Claude for iOS or Android. As a Team plan, we use **Organization settings > Billing** (Max and Ultra use **Settings > Billing**) and select the organization under **API credits**. Please note that linking accepts the program terms.

Thanks,
Priya